**Q: Writing a script that rebuilds a conversation from exported Claude traces. What do I read, and will attachments come along?**

Read the `anthropic.messages.create` server span, which the Claude API emits for a Messages API request. When the content mode is Full content (prompts and responses included), that OpenTelemetry span splits the conversation across three attributes:

| Part | Attribute |
|---|---|
| System prompt | `gen_ai.system_instructions` |
| Messages sent in the request | `gen_ai.input.messages` |
| Response | `gen_ai.output.messages` |

Attachments won't come along. An image or a document is represented in span content only by its type. Have the script check `anthropic.content.truncated` too: when it's `true`, the content exceeded the span's limit (0.75 MB by default) and was shortened.